Restoring the database of self-hosted Claude Managed Agents on Kubernetes brings back only the environment keys that existed at backup time. A newer key fails the check that a Job runs once the servers have started, and `helm upgrade` fails with it even though the servers are ready. To confirm this, set `$server` to your server's Deployment name in another terminal:

```bash
server=$(kubectl -n cma-server get deployment -l anthropic.com/role=server -o jsonpath='{.items[*].metadata.name}')
```

Start the server's `helm upgrade` again. During its wait, run the following with a name listed under `environments` in the server values file:

```bash
kubectl -n cma-server logs job/$server-environment-<environment-name>
```